Dana runs a dog grooming shop and pays for online ads she barely has time to look at. She wants help trimming waste, but she worries that an assistant with access to her ad account might start flipping switches on its own.

The ad-manager skill in Anthropic's small-business plugin addresses that worry in a reference file called the Change Playbook. It lives at `small-business/skills/ad-manager/reference/change_playbook.md` in the GitHub repository anthropics/knowledge-work-plugins. The file lists the ad account changes worth making, such as budget changes, pauses, targeting changes and new ads, along with the approval gate each needs before it happens.

Its reasoning is that every one of these changes spends, stops or redirects the owner's money. The playbook puts the line this way: "Recommending one is free. Making one requires a fresh yes." Claude may suggest changes to Dana freely, but acting on one waits for her approval.